Support analyst Léo maintains a small script that explains to colleagues why Claude's file edit did not go through. It prints a blank line on some failures, because it expects a sentence of explanation every time.

In the Claude Messages API, that sentence is optional. A `text_editor_code_execution_tool_result_error`, the failure form of a `text_editor_code_execution_tool_result` block's `content`, has an `error_message` that may be a string, null or absent. The `error_code` is the required field. Its five values are `invalid_tool_input`, `unavailable`, `too_many_requests`, `execution_time_exceeded` and `file_not_found`. Léo's script should branch on `error_code` and add `error_message` only when it has a value.

```json
{
  "type": "text_editor_code_execution_tool_result_error",
  "error_code": "file_not_found",
  "error_message": null
}
```